**`thinking` and `redacted_thinking` blocks in tool conversations (Claude API)**

`thinking` blocks hold Claude's reasoning and carry a `signature`. `redacted_thinking` blocks have content that is not human readable. On Claude Sonnet 5.5, both kinds must stay in the conversation history when tool results are sent back, with signatures preserved. The API accepts a replay that leaves thinking blocks out, but the model then continues without the reasoning it did before the tool call. Reusing the whole response in the Python SDK keeps both types:

```python
{"role": "assistant", "content": response.content}
```